**Which library verifies an organization webhook signature?**

A team building a receiver for `external_key.failed` events doesn't need a special verification tool. The check to run before acting on an event is a signature verification against the endpoint's signing secret, and any library that implements Standard Webhooks can do it. That works because organization webhooks, a Claude API beta feature, follow the Standard Webhooks specification. Each request Anthropic sends arrives with a `webhook-signature` header, alongside `webhook-timestamp` and `webhook-id`.